**Building an agent that denies instead of prompting**

Some agents should use a short, fixed set of tools and refuse anything else that would need a prompt. The Claude Agent SDK supports this by approving the listed tools and turning each remaining prompt into a denial. Listed tools still don't get approval for network-path reads or for actions no mode auto-approves, and an installed mod may approve some calls that would otherwise be denied. The recipe is an allow list plus `dontAsk` mode, shown here in TypeScript:

```typescript
const options = {
  allowedTools: ["Read", "Glob", "Grep"],
  permissionMode: "dontAsk" as const
};
```